Priya, an IT administrator at an architecture firm, keeps a spreadsheet of which desktop extensions her organization has approved and when an approval was withdrawn. People forget to update it, and it no longer matches reality.

The Compliance API's activity feed already holds that history. When a desktop extension is added to an organization's allowlist, the feed records `desktop_extension_allowlisted`. When it is taken off that allowlist, the feed records `desktop_extension_removed_from_allowlist`. Both activities identify the extension by its DXT extension ID in `extension_id`, so Priya can group them by that field.

```http
GET /v1/compliance/activities?activity_types[]=desktop_extension_allowlisted&activity_types[]=desktop_extension_removed_from_allowlist
```

A page of results can hold fewer than `limit` activities while `has_more` is `true`, so her script should continue paging until `has_more` is `false`.